**Q: How do I get Claude to make something for me by voice, and where does the file end up?**

On Pro, Max, Ultra, and Team plans (not Free or Enterprise), you can hand Claude a task in voice mode using Claude Mobile, Claude Desktop, the web, or CarPlay, but not Claude for Apple Watch:

1. Turn on voice mode in a chat.
2. Describe what you want, for example: "I'm meeting a customer tomorrow. Find my notes from our last few calls and make me some slides."
3. Continue talking while Claude works. It tells you about the results as the conversation goes on.
4. Open the completed work in that same chat.

Keep an eye on usage. Tasks count toward your usage limits, so you may hit those limits earlier than you would in an ordinary voice conversation.